Claude for Manufacturing's job, according to the Anthropic plugin's scheduling document, is to make all three ways of triggering the morning report produce the same output. The three are Claude Code's scheduling, an operating-system scheduler, and a person asking. Two properties of the run buy that consistency: idempotence, meaning a re-run for the same production day rewrites that day's report, and the no-questions rule, under which the unattended run asks nobody anything.